A sales director blocks out one afternoon to watch a new customer request become a finished price, and is surprised to hear that the work may stop partway through.

The `rfq-to-quote` skill in the Claude for Manufacturing plugin is built that way on purpose. It states that its chain "does not run in one sitting" and that building it as though it does is the main way it goes wrong. Steps 1 to 5, which cover reading the RFQ (request for quote), checking it, drafting questions and giving a provisional bid/no-bid, happen when the RFQ lands. The chain then pauses while the customer answers, often for days. According to the skill, that wait is usually the longest single stretch in quote turnaround. For this reason it treats the inquiry as resumable state, to be continued once answers arrive.